After missing two weeks, an engineering manager comes back to a retrospective board covered in sticky notes and needs to know what her team decided. With the Miro connector for Claude, she can drop the Miro board URL into Claude and have it pull out the themes, the decisions and the open questions. The connector's listing names retros, planning sessions and strategy maps as the kinds of boards this works on, so the same move serves for the quarterly planning board too. She also half remembers an older board where the team discussed on-call rotation but cannot recall its name. The Miro connector lets her search across every board she has access to, so she can ask Claude to find it rather than clicking through boards one by one.